**Pairing session: two Go developers turn off the web tools**

Ines and Tomas were configuring the built-in tools (`agent_toolset_20260401`) of an agent in Claude Managed Agents with the Go SDK. The agent needed files and a shell but no web access through `web_fetch` or `web_search`.

Ines sketched the target as JSON first. `default_config.enabled` stays `true` so that the other tools remain available, and `configs`, the list of per-tool overrides, disables the two web tools:

```json
"default_config": { "enabled": true },
"configs": [
  { "name": "web_fetch", "enabled": false },
  { "name": "web_search", "enabled": false }
]
```

Tomas asked why the entries had no `type`. Ines explained that `name` selects the tool and `type` only repeats it. A request may leave `type` out because the server infers it, though every response contains it.

He then opened an old helper that built every entry from one shared config struct. Ines said that it had to go: in Go, as in Java, C# and PHP, each entry is now built from its tool's own type. Go expresses this through a union:

```go
BetaManagedAgentsAgentToolConfigParamsUnion{OfWebFetch: &anthropic.BetaManagedAgentsWebFetchToolConfigParams{...}}
```

For the second entry Tomas used the `OfWebSearch` arm. The other six arms, Ines noted, are `OfBash`, `OfRead`, `OfWrite`, `OfEdit`, `OfGlob` and `OfGrep`. A colleague's C# service did the same job with `new BetaManagedAgentsWebFetchToolConfigParams { Enabled = false }`.

Tomas's last question was where web settings would go if they enabled a web tool later. They belong in those same two entries, which accept web settings on top of `enabled` and `permission_policy`.